**Q: Which orgs stay on live artifacts in Claude Cowork?**

Three kinds, according to Anthropic's claude.com changelog entry announcing that Claude Cowork now makes standard artifacts. An organization keeps using live artifacts if it has customer-managed encryption keys, zero data retention, or a HIPAA-ready configuration. Any one of those setups is enough. Outside those organizations, Cowork now produces standard artifacts, the same kind available elsewhere in Claude and first launched in Claude Code. The changelog separately says that live artifacts made before August 19 stay in the Artifacts view and keep working.